**No SSO here. I'd like to turn on member invites for our Enterprise Admin Console organization and auto-approve new members to save time. Any catch?**

The first half is fine: without single sign-on, you can turn on **Member invites** under **Organization settings > Organization and access**. The catch is auto-approval. If you restrict Claude Desktop users with permission policies, don't set **New member approval** to **Approve automatically**. With that setting, a restricted user can leave your Claude organization, join it again in no group, and get the organization-wide settings. For example, someone whose group has a tighter policy could shed it by leaving and rejoining.